**Deleting an individual Claude account and Claude Tag data**

Deleting one's own Claude account, on Team and Enterprise plans, doesn't remove the Claude Tag data the organization holds about that member. Their direct-message conversations, notes, and account link (between their Slack and Claude accounts) all remain, although Claude stops responding to them. A member who wants the link and its tokens removed can select **Disconnect** in Slack before deleting their account.